**I'm about to submit a huge Claude batch where every request uses web search. Should I write my own backoff so it doesn't burn through our search rate limit?**

You don't have to handle this yourself. The worker behind the Message Batches API throttles the `web_search` server tool for each organization, so that the high concurrency of batch processing doesn't use up your organization's web-search rate limit. When a request is throttled, the batch retries it automatically, with no code needed on your side.

The tradeoff is time: a very large batch that relies on web search might take longer to complete. Allow for that in your schedule, and poll until the batch's `processing_status` is `ended`.